`ChatOptions.Tools` is where tools from the MCP C# SDK (`ModelContextProtocol`) go when you call the Claude API through `IChatClient`, the `Microsoft.Extensions.AI.Abstractions` interface that the Anthropic C# SDK implements. The MCP tools are used directly. The list returned by `ListToolsAsync` is spread into `Tools`, and the options object is then passed to `GetResponseAsync`:

```csharp
using Anthropic;
using Microsoft.Extensions.AI;
using ModelContextProtocol.Client;

AnthropicClient client = new();

IChatClient chatClient = client.AsIChatClient("claude-opus-5-6")
    .AsBuilder()
    .UseFunctionInvocation()
    .Build();

McpClient learningServer = await McpClient.CreateAsync(
    new HttpClientTransport(new() { Endpoint = new("https://learn.microsoft.com/api/mcp") }));

ChatOptions options = new() { Tools = [.. await learningServer.ListToolsAsync()] };

Console.WriteLine(await chatClient.GetResponseAsync("Tell me about IChatClient", options));
```